A payroll software team validates every incoming JSON object against a schema that forbids extra keys and unlisted values. The plan is to apply the same rule to the cases and messages fetched from Anthropic.

That rule is too strict for the Safety Cases API, which is in beta as part of the Compliance API. Anthropic can add new fields, new `policy_categories` values, new `enforcement_action` types, and new close reasons in `status.reason.type`. It can also add kinds of Safety Notice, the messages it sends about Safety Cases or about an organization, beyond the `kind.type` values `response_requested`, `warning`, and `question`. Client code should accept whatever it doesn't know. In practice, the schema allows additional keys, and any branch on these values has a default path that keeps the record rather than rejecting it.